What if the backup fails halfway through loading? That worry keeps a developer at a meal-kit company from touching the database behind its menu-planning agents, since a half-loaded backup on top of live data would leave nothing usable.

The restore procedure for self-hosted Claude Managed Agents avoids that risk. First stop your clients and any workers that you started yourself. Then load the backup into a second, separate database named `<database>_restored`, so that a failed load can't harm the current one.

The new database needs attention as soon as it exists. Any PostgreSQL role can connect to a new database and read its live session text. If the current database restricts `CONNECT` or has default privileges, repeat those settings right after creating the second database. The meal-kit company's database restricts `CONNECT`, so the developer applies the same restriction to `<database>_restored` immediately.